Asking someone in Zoom Team Chat to accept or refuse an expense report can be done with three buttons in different styles: `Primary` (blue) for Approve, `Danger` (red) for Reject and `Default` (gray) for View Details. Above that `actions` row, a card can carry a `head` title, a `message` saying who submitted the report, a `fields` block with the amount, category and date, and a `divider`. This design is the Approval Request sample in the Message Card Components Reference of the partner-built Zoom plugin in Anthropic's knowledge-work-plugins repository.

```javascript
{
  "type": "actions",
  "items": [
    { "text": "Approve", "value": "approve_500", "style": "Primary" },
    { "text": "Reject", "value": "reject_500", "style": "Danger" },
    { "text": "View Details", "value": "details_500", "style": "Default" }
  ]
}
```